A developer at a fund administrator has built an assistant for an end-to-end workflow that Anthropic's finance examples don't cover yet. He would like to contribute it and needs to know how to lay out the folders.

In the anthropics/financial-services repository (Claude for Financial Services), a new agent needs two directories that share the same slug, or short name:

- `plugins/agent-plugins/<slug>/`, containing `agents/<slug>.md` and `skills/`
- a matching `managed-agent-cookbooks/<slug>/`

The first is the self-contained plugin, made up of the system prompt and the skills that it uses. The second holds the Managed Agent wrapper for headless deployment: `agent.yaml`, depth-1 subagents and steering examples. Both are expected because each agent ships as a Claude Cowork plugin and as a Claude Managed Agent template.